# Decision Guide: SCIM or JIT Provisioning for Claude with Microsoft Entra ID

Microsoft Entra ID (formerly Azure Active Directory) can be the single sign-on (SSO) identity provider for Claude Team plans, Enterprise plans, and Console organizations that have a parent organization. Provisioning, the process that brings people into the Claude organization, is not the same for all three.

**Are you on a Team plan?** SCIM provisioning is not available. Skip the SCIM configuration; JIT (just-in-time) provisioning can be used instead.

**Are you on an Enterprise plan or in an eligible Console organization?** SCIM is available, provided that you hold a Microsoft Entra ID P1 or P2 license. Not every Console organization is eligible.

**If you choose SCIM**, configure it inside the Claude application in Entra:

1. Go to **Provisioning → Get Started** and set **Provisioning Mode** to **Automatic**.
2. Copy the **Tenant URL** and **Secret Token** from the WorkOS setup flow in Claude's Identity and access settings, and enter them.
3. Click **Test Connection**.
4. Under **Mappings**, confirm that the email attribute points to the same field as the SSO email claim, which is typically `user.mail`.
5. Switch **Provisioning Status** to **On** and save.

**On any plan**, assignment controls access. Open **Users and groups** in the Claude application and assign the people or groups who should use Claude. Only those who are assigned get provisioned and are allowed to sign in through SSO, so turning SCIM on does not bring in anyone who is unassigned.